A default runtime posture for local Model Context Protocol (MCP) servers is an organization's documented decision about how those servers run on managed machines. One example of such a rule is "third-party servers run in containers with no home-directory mounts". Administrators set and write down this default so that isolating a server process does not depend on whether each individual user takes the initiative to do it.